**A renamed repository rejected from a Claude Tag Bundle**

Former names aren't accepted as added entries in a Bundle's repository list. An entry counts as added when it isn't in the same list in a current read. The Claude Tag API (beta, Claude Enterprise organizations only) answers with status `400` and supplies the replacement in `error.details.current_names`, so you can swap the entry and resend the list. The code in `error.details.error_code` is `repository_renamed`.